`customer-inquiry-intake`, a skill in the Claude for Manufacturing plugin (published in the anthropics/claude-plugins-official repository), titles Step 4 of its bid/no-bid reference "Recommend, never decide". At that step the skill produces one of two values, `bid` or `no_bid`, and attaches reasoning to it. The reasoning is meant to be read by the estimator, the person at the plant who prices incoming requests for quote, and it is written so that the estimator can disagree with it.